A technical writer uses Claude Code in fullscreen and has a habit of tapping Ctrl+L twice to start over. After an update, the double tap only redraws the screen, and she suspects a bug.

The behavior is intended. Claude Code 2.1.238, released August 20, 2026, changed Ctrl+L and Cmd+K in fullscreen to always just repaint, and it removed the shortcut in which a double press ran `/clear`. To get that effect, she types the command herself:

```
/clear
```

She can also press Ctrl+L or Cmd+K as often as she likes to redraw the fullscreen display without triggering a clear. The same change meant that 1-row nvim terminals no longer set off automatic `/clear` loops.